**Our lockfile pins Zod below 3.25. What are my options for Claude tool runner tools in TypeScript?**

You can upgrade Zod or go without it. `betaZodTool()` is the recommended helper for the tool runner (beta) in Anthropic's TypeScript SDK, since it combines type-safe tool definitions with Zod validation, but it requires Zod 3.25.0 or higher. If you can't raise the pin, use `betaTool()`, which describes the tool's input with JSON Schema and has no need for Zod. The trade-off is validation: the input that Claude generates for a `betaTool()` tool is not checked at runtime. Where your tool depends on well-formed arguments, validate them yourself inside `run`, the function that executes when Claude calls the tool.